**The limitation of rolling buffers**

Rolling buffers, which keep only a computer use agent's most recent screenshots, have one real limitation according to Anthropic's May 13, 2026 article on computer and browser use with Claude: anything outside the buffer is gone. The original instructions, what the agent already tried and where it is in the task all disappear with the pruned screenshots. Anthropic considers that fine for short tasks of under about 50 actions. Longer tasks should combine the rolling buffer with compaction, which summarizes the history.